**How to move a TypeScript MCP server from SDK v1 to v2**

The mcp-builder skill in Anthropic's anthropics/skills repository includes the Node/TypeScript MCP Server Implementation Guide (SDK v2). It gives these steps for upgrading a Model Context Protocol (MCP) server that still depends on the v1 package, `@modelcontextprotocol/sdk`.

1. Go to the package root and run the official codemod, a tool that edits source files automatically:

```bash
npx @modelcontextprotocol/codemod@latest v1-to-v2 .
```

It rewrites four things: imports, `package.json`, registration calls, and handler context access.

2. Find what it left for you. Wherever the codemod could not rewrite code safely, it leaves a marker, and this search lists every such spot so that you can fix it:

```bash
grep -rn '@mcp-codemod-error' .
```

3. Run the TypeScript compiler as the third command:

```bash
npx tsc --noEmit
```

4. Confirm that `zod` has ended up at `^4.2.0` or later.

5. Run your formatter, then your tests.

The guide's quality checklist adds the conditions for a finished project. The `bin` entry points at `dist/index.js`, and the first line of `src/index.ts` is `#!/usr/bin/env node`. Verification has two parts: `npm run build` completes without errors, and the self-check script passes against the built server. That script starts the built server, calls its tools as a client would, and exits non-zero on any failure.

The SDK's full upgrade guide is at `https://ts.sdk.modelcontextprotocol.io/v2/migration/upgrade-to-v2.md`.